Users of a bookkeeping chat app complain that the assistant seems frozen. It reconciles invoices through a long series of tool calls, and the screen shows almost nothing until the end. The app runs Claude Sonnet 5.5 with adaptive thinking on the Claude API and displays only `text` blocks.

The model has been writing progress notes between tool calls all along. Claude Sonnet 5.5 returns notes longer than a sentence or two as progress-update `thinking` blocks, and at the default `thinking.display` setting the text of those blocks is empty. A client limited to `text` blocks can look silent through a long agentic turn. The gap matters most in chat interfaces and other products where someone watches the work live. With adaptive thinking, the fix is to set `display` to `"updates"`, send the `thinking-display-updates-2026-08-18` beta in the `anthropic-beta` header, and render `thinking` blocks that have text.